Two colleagues at an engineering consultancy that uses Claude Enterprise want different things from its spending data. A department head would like to ask an ordinary question about costs and get an answer in ordinary words. A data analyst wants reporting on both usage and cost.

Anthropic's webinar "Scaling Claude with Cost Controls" presents a tool for each need. Analytics Chat gives natural language cost answers, which Anthropic also calls "plain-English cost answers," and that suits the department head. The Analytics API provides usage and cost reporting, and that suits the analyst.

Both tools belong to the lightweight setup that Anthropic says one admin can turn on the same day to make consumption-pricing spend predictable. The other parts are model defaults and per-teammate spend visibility. The webinar is on demand and runs 45 minutes.